Noise floor, in the `/claude-api hillclimb` workflow for improving a Claude-powered app against a fixed eval, names the point where a lever (whatever is being edited each round) yields no measurable gain. The test is a comparison: pass/fail flips between runs of identical code are as large as the score change from one round to the next. These failures go in the variance bucket. From there, the best-so-far variant is reported, and the user is offered more reps (repeated runs per case) or a different target.